To match a denial from an Inference hooks AI security server with the record kept in your own system, use the identifiers that Anthropic includes in each denial record. The same place shows when the Claude Enterprise organization's Inference hooks configuration changed, when the circuit breaker tripped, and which requests proceeded without inspection for lack of a verdict. All of these records live in the organization's Activity Feed.